# Decision guide: will Claude's JSON outputs fit this request?

JSON outputs belong to structured outputs on Claude Platform. You send a schema in `output_config.format`, and Claude returns JSON that follows it. Work through these questions before adding one.

**1. Which API does the work run through?** Structured outputs are offered through the Messages API (`/v1/messages`) on every model. The platforms are the Claude API, Microsoft Foundry, Claude Platform on AWS, Amazon Bedrock, Amazon Bedrock (bedrock-runtime), and both the Anthropic managed and Google managed forms of Claude Models on Google Cloud. Managed Agents doesn't have structured outputs.

**2. Are citations enabled?** If so, the combination fails with a 400 error. Citations need citation blocks placed between pieces of text, which strict JSON schema constraints don't accommodate.

**3. Does the request use web search?** It will go through. Plan for JSON without citations, because none are attached.

**4. Does the request prefill the response?** Prefilling, where you write the start of Claude's reply, is incompatible with JSON outputs. Choose between the prefill and the schema.

**5. How should results be delivered or estimated?** These three features all work with structured outputs:

| Need | Feature | What it provides |
| --- | --- | --- |
| Large volume | Batch processing | Processing at scale, discounted 50 percent |
| A token count | Token counting | A count with no schema compilation |
| Incremental output | Streaming | The output in pieces |

As an example, a nightly classification run on the Messages API with no citations and no prefill passes every check and can use batch processing. The same schema can't be attached as a structured output in Managed Agents.